**Q:** What has to be switched on before I can request 720P or 1080P video in the Zoom Video SDK for Web?

**A:** WebRTC mode. According to the video-rendering guide in the partner-built Zoom plugin for Claude, HD video at 720P or 1080P requires it, and you enable it by setting `webrtc: true` in the options passed to `client.init()`. After that you can pass the higher `VideoQuality` values to `attachVideo()`. The guide's example also calls `stream.isSupportHDVideo()` to check that the device supports HD before it requests 1080P.

```javascript
await client.init('en-US', 'Global', {
  patchJsMedia: true,
  webrtc: true,  // Required for HD video
});

const element = await stream.attachVideo(userId, VideoQuality.Video_720P);

if (stream.isSupportHDVideo()) {
  const hdElement = await stream.attachVideo(userId, VideoQuality.Video_1080P);
}
```